**Worked example: the first three steps of `/fact-check`**

This example follows a made-up claim through the `/fact-check` command of the research agent in Anthropic's claude-agent-sdk-demos repository. The user types:

```
/fact-check The town's bridge opened last year and is the biggest in the region
```

The command file, `fact-check.md`, begins with YAML frontmatter (a metadata block) containing `description: Fact-check claims or verify information` and `argument-hint: "<claim or statement to verify>"`. Its prompt has the line "Fact-check the following claim: $ARGUMENTS", and the sentence about the bridge enters at the `$ARGUMENTS` placeholder.

**Step 1, claim decomposition.** Claude is instructed to break the claim into verifiable components, identify the key facts to check, and note ambiguities. The bridge claim has two components, the opening date and the size ranking. "Biggest" is an ambiguity, since it could refer to length or to height.

**Step 2, source search.** Each factual component gets its own search. The prompt asks for primary sources, with official data and academic papers as its examples, and for secondary sources, meaning reputable journalism. It also directs Claude to look for counter-evidence, which here would include any sign of a larger bridge nearby.

**Step 3, verification assessment.** One of five verdicts is assigned per component. Strong supporting evidence for the opening date would make it TRUE, and strong contrary evidence would make it FALSE. The size ranking would be UNVERIFIABLE if the available sources could not confirm it, PARTIALLY TRUE if some aspects were correct and others not, or MISLEADING if it were technically true but short of context.